A terminal tab that still shows progress after Claude Code has ended its turn is behaving as designed when background work continues. Running background subagents or dynamic workflows keep the indicator up, and it goes away when the session becomes idle. This tab or taskbar indicator, which Claude Code reports only in ConEmu, Ghostty 1.2.0 or later, and iTerm2 3.6.6 or later, is controlled by the Boolean setting `terminalProgressBarEnabled`. A value of `false` hides it.